**Q: I assumed the database help in Claude's AWS Core plugin was only for relational databases. We're weighing a graph store and a time-series store too, so is it of no use there?**

That assumption is mistaken. The AWS Core plugin in the Claude plugin marketplace includes skills for databases across seven kinds of engine: relational, key-value, document, wide-column, graph, time-series, and in-memory. Graph and time-series engines are both on that list. The listing also uses two verbs for these skills, "select and operate", so they address choosing a database as well as running one. A team that is still comparing engine types is within the plugin's described scope, and so is a team that has already chosen and needs to operate its database on AWS.